**Kind and parent of `anthropic.sessions.<method>`**

`anthropic.sessions.<method>` OpenTelemetry spans for Sessions API requests come from both the Anthropic SDK, with kind `CLIENT`, and the Claude API, with kind `SERVER`. The SDK span's parent is the span current in the application when it calls the method, or none if no span is current. The API span's parent is the span in the request's `traceparent` header, which is the SDK span for requests from the SDK. Without that header it has no parent. The API span has no children.